EULER for Partner Managers is a plugin listed in the Claude marketplace. It supplies skills for partner-relationship managers and works at customer-admin scope. The skills orchestrate the EULER MCP, the set of EULER tools that Claude calls, to produce four kinds of work: a Quarterly Business Review, pre-meeting partner briefings, a pulse of the whole partner portfolio, and triage of approvals.